Claude Sonnet 5 gained from keep-alive requests under only one of the pause patterns reported here. A keep-alive is a `max_tokens: 1` request that refreshes the Claude API's 5-minute prompt cache. In Anthropic's runs of August 23, 2026, the method cost 7.7% less than the 1-hour cache duration with 5% of turns paused. With 10% paused the two cost about the same, and with a pause of 6 minutes or more before every turn the keep-alives cost more. The 1-hour duration is therefore the setting for this model.